**The Claude Tag settings map**

The Claude Tag settings map is a reference that lists every setting in Claude Tag, the product that has Claude working in a team's Slack channels on Team and Enterprise plans. For each setting it states who is in control. Three groups share that control: admins, channel members, and users. Because no single group owns all the settings, the map shows which of the three a given change belongs to.